At least 16,000 tokens normally, and at least 64,000 tokens with streaming when the effort level is `xhigh` or `max`: these are the sizes to allow for a conversation summary from Claude Opus 5.6. That model produces lengthy summaries, and a summarization call that hits its cap yields no summary. The figures apply to `max_tokens` on a Claude API request that carries `"compaction": {"type": "summarize"}`, the feature called on-demand compaction, which is in beta under the `compact-2026-09-04` header.